**How do I tell whether the Claude Code self-hosted orchestrator is healthy? Its `/healthz` always says 200.**

The orchestrator is the optional autoscaling process that starts runners as sessions queue in a Claude Code self-hosted environment (public beta on Team and Enterprise plans). Its `/healthz`, served on its health port, returns `200` whenever the process is alive, so the status code won't reveal failing polls. The body does, through these top-level fields:

- `connected`: whether the most recent poll succeeded.
- `last_error`: the reason, when `connected` is `false`.
- `queue_counts`: spawn request counts by state.

Gate your readiness checks and alerts on `connected` to catch polls that fail. On Claude Code v2.1.341 or later, `GET /readyz` gives an HTTP readiness probe that signal as a status code.